Marisol teaches cooking classes and worked out a pantry-substitution guide in a long conversation with Claude. Her sister wants to read it but has never signed up for Claude and doesn't intend to. Marisol was about to paste the whole exchange into an email, message by message.

A public link does the job more simply. When Marisol shares the Claude chat with a public link, anyone holding that link can open a snapshot of the conversation, and no Claude account is required. The option exists on Free, Pro, Max, and Ultra plans.

Her sister will be able to read but not reply. A public link is view only, so a viewer can't continue the chat. If she has a follow-up question about swapping buttermilk, she can't type it into Marisol's conversation.